The social-content-engine skill in Anthropic's Small Business plugin stages HubSpot posts with one call per calendar row:

```
POST /marketing/v3/social/posts
{
  "campaignId": "<campaign_id>",
  "channelId":  "<hubspot_channel_id>",
  "content": {
    "body": "<approved caption text>"
  },
  "scheduledAt": "2026-06-03T10:00:00Z",
  "attachments": [
    {
      "url": "<canva_export_png_url>"
    }
  ],
  "status": "SCHEDULED"
}
```

The caption in `content.body` can hold at most 2,000 characters. Each `attachments[].url` must be a public URL, and a Canva export URL works. The `status` field is always `"SCHEDULED"` and never `"PUBLISHED"`.